A stricter permission mode for an MCP server can be registered in a TypeScript Agent SDK session before that server has connected. Claude Code stores the override regardless and starts enforcing it once a server whose name matches exactly comes online. Because an unknown name might be a typo, the promise resolves with `{ warning }` in this case, and an application should read it as a spelling check and not as an error. The method that behaves this way is `setMcpPermissionModeOverride()`, which needs SDK v0.3.187 or later and streaming input mode.